**In a slide deck I captioned one of Anthropic's Claude cost charts as "amount billed." The axis reads "notional USD." Did I get that wrong?**

Yes, change the caption. In Anthropic's cost-optimization guide, a chart labeled "notional USD" does not report invoices. Its values are calculated: each request's token counts are priced at the stated per-token rates. For Claude Sonnet 5, for example, those rates are $2 USD per million input tokens and $10 USD per million output tokens. Something like "token counts priced at stated rates" would be an accurate caption. Not every chart is built this way. The WideSearch cost-concentration chart, by contrast, was costed from per-request billing records.